**Q: We use strict tool calls and plan to move past Claude 5.5. Anything new my response handler should expect?**

Yes, a new stop reason. As of December 21, 2026, a Claude API response that uses strict tool calls or structured outputs can stop with `schema_enforcement_failed`. The value means that the output didn't match the schema you supplied. It happens in rare cases, on models later than Claude 5.5.

Anthropic asked developers to prepare before switching models:

- Handle `schema_enforcement_failed` in your code.
- Update your SDK.
- Read the guidance on troubleshooting structured outputs and on nonstandard keywords.

A handler that assumes every strict tool call conforms to its schema needs a branch for this case, so that mismatched output isn't treated as valid.